**`file_upload` in the browser use tool**

`file_upload` is a member of the Claude API's `browser_toolset_20260801`, disabled by default, that sets files directly on an `<input type="file">` element. Doing so is more reliable than driving a native file chooser. Its `target` has to be an element reference, such as `{"type": "ref", "ref": "ref_12"}`, and cannot be a coordinate, because the call needs the element's identity. The files are specified with `paths`, `document_ids`, or both, and at least one of the two is required.